`"type": "environment_variable"` marks a Claude Managed Agents (beta) vault credential whose value appears in the sandbox only as an opaque placeholder. The real secret replaces the placeholder at egress, the point where a request leaves the sandbox. Two limits apply to that replacement. It happens only on requests to the credential's allowed hosts, and it covers request headers and body only, so a placeholder in the URL path is never substituted. This credential type is not yet supported on self-hosted sandboxes.